Helping millions of students build reading comprehension and background knowledge through individualized, conversational learning is the purpose Anthropic's customer case study gives for a set of new features built on the Claude Platform. The features belong to a reading assessment and personal tutoring technology that is AI-powered and includes advanced speech recognition for children. That technology is Amira, made by Amira Learning, which the case study lists as a small North American company in the education industry.